**Cleaning VS Code user settings after removing Claude Code**

After you uninstall the Claude Code extension, your VS Code user settings still hold the values you configured for it, so clearing them is a manual edit. Bring up the settings as JSON by running **Preferences: Open User Settings (JSON)** from the Command Palette. The lines to delete are the ones whose keys begin with `claudeCode.`, known together as the `claudeCode.*` settings.